**Opening package sites also opens GitHub to outgoing data**

Letting the agent's shell reach package sites such as npm and PyPI in Claude Desktop on third-party (3P) carries a side effect. The shortcut that opens those sites includes `github.com`, so commands can upload data there as well, using the credentials of any account. That shortcut is the `$packageManagers` value in the egress allowlist `allowedEgressHosts`, supported from Claude Desktop 20.3155.0. To check exactly which hosts you would be opening, add the value in the in-app configuration window, then look at **Egress**.